**Our naming policy prefixes every Kubernetes Secret. For the manual MCP tunnel Helm install, can I rename the Secrets, and the keys inside them too?**

Rename the Secrets freely, but leave the keys alone. Manual provisioning with Anthropic's MCP tunnel chart 2.1.0 (research preview on Claude Platform) needs two Secrets, named in `values.yaml`:

```yaml
external:
  tunnelTokenSecretName: mcp-tunnel-token   # must contain key: tunnel-token
  serverCertSecretName: mcp-tunnel-cert     # must contain keys: tls.crt, tls.key
```

The chart looks for `tunnel-token` in the first and for `tls.crt` and `tls.key` in the second. With those example names, create them in the `mcp-tunnel` namespace:

```bash
kubectl -n mcp-tunnel create secret generic mcp-tunnel-token \
  --from-literal=tunnel-token='eyJ...'
kubectl -n mcp-tunnel create secret generic mcp-tunnel-cert \
  --from-file=tls.crt=data/tls.crt \
  --from-file=tls.key=data/tls.key
```